spiffe-helper does three jobs in the file-based setup that connects Idira Secure Workload Access (SWA) to the Claude API. It fetches a JWT-SVID (the workload's SPIFFE identity token) from the SWA Agent, writes it to a file for the Anthropic SDK to read, and replaces it before it expires. Restrict the file so that only your workload can read it, since any process able to read it can call the Claude API as your workload.